# Reusing an already packaged server in a plugin

Tomasz already distributes his issue-tracker MCP server as a single packaged `.mcpb` file. To save time, he planned to drop that file into a plugin for the Claude plugin directory, or else have the plugin download it from his website.

Validation in the developer portal objects to both plans. A server declared as a `.mcpb` or `.dxt` bundle is held for a reviewer with **Bundled MCP server not inspected**, and a bundle fetched from a URL blocks the submission. Each MCP server should be declared with `command` and `args`, or with `url`. Tomasz puts the server's code in the plugin and writes this `.mcp.json`, where `${CLAUDE_PLUGIN_ROOT}` is the variable Claude Code sets to the plugin's installation directory:

```json
{
  "mcpServers": {
    "my-server": {
      "command": "node",
      "args": ["${CLAUDE_PLUGIN_ROOT}/server.js"]
    }
  }
}
```